`parentSettingsBehavior` matters when a Claude Code admin adds a managed `modelSettings` auto-compact entry to a computer that runs the Desktop app and has no managed settings yet. Setting it to `"merge"` keeps Desktop's own policy in effect.

```json
{
  "parentSettingsBehavior": "merge",
  "modelSettings": {
    "claude-opus-5-5": { "autoCompactWindow": 1000000 }
  }
}
```

Where Desktop users on Windows work in WSL, the admin should also allow WSL sessions, since Desktop turns them off on managed devices.